Version 4.6 is the starting point for both Opus and Sonnet, and Fable / Mythos qualify at versions 5, 5.1 and 5.2. That list describes which models can have the Claude API summarize their earlier conversation context automatically once input grows large (150K input tokens by default). A team picking between models for an agent that will hold very long sessions can check its candidates against those ranges first. The capability in question is compaction, and it is offered as a beta feature rather than a generally available one.